**Does "false" mean hands off?**

While updating a class-scheduling plugin, a gym franchise's developer got a server error with the response header `x-should-retry: false`. He took it as an order to stop, and still cannot say whether his files were saved.

For a failed upload through the Plugins API on Claude Platform, that value only warns against repeating the request without a check. Both checks for a stored upload still apply.

If Create a plugin failed, resend the create anyway, because the response is the check. Success means that the first attempt almost certainly stored nothing, and `409 plugin_name_taken` calls for inspecting the existing plugin.

His failure came from Create a version, so he lists the plugin's versions and looks at those newer than the `latest_version_id` he recorded beforehand. If one is his, he uses it. Otherwise he uploads again, waiting with backoff between uploads.